Claude Cowork lets a person begin a task on one device and continue it on another. Someone can describe a task in the Claude mobile app on a phone, then finish the same work later at a desk. This works because conversations and files are saved to the person's Claude account, so they can be opened in a browser, in Claude Desktop, and in the mobile app. Cowork is offered on Pro, Max, Ultra, Team, and Enterprise plans.